**Q: Can my WorktreeCreate hook just print something like `../feature-auth`? I figured Claude Code only takes absolute paths.**

A relative path is accepted. Claude Code resolves it against the directory the hook ran in and collapses any `.` or `..` segments along the way. The result has to be a directory Claude Code can enter. If it isn't, the session prints an error naming the path and exits with code 1, so confirm the directory exists before the hook returns it. The rule differs for absolute paths: one that contains `.` or `..` segments is refused. Any path passing through a symlink below the repository root is refused as well.